**New to Claude Managed Agents here. I have my API key and version header sorted. Is there some beta flag I have to switch on too?**

Yes. Managed Agents endpoints require one more header beyond `anthropic-version` and the API key:

```
anthropic-beta: managed-agents-2026-04-01
```

You write it yourself when you send HTTP requests directly. With the SDK there is nothing to add, since it attaches the header to every call under these namespaces (Python spelling): `client.beta.agents`, `client.beta.environments`, `client.beta.sessions`, `client.beta.vaults`, `client.beta.deployments` and `client.beta.deployment_runs`. Memory stores are the exception to remember: their endpoints take `agent-memory-2026-07-22` in place of that value, and the SDK sets that one as well.